Bills went up, not down, after a recycling-plant dashboard team paired a thrifty model with a stronger helper to read tonnage charts. Logs show the helper being called on most jobs. On Claude Managed Agents that helper is an advisor, a second model that the executor (the model doing the task) consults. When a consult fires on most tasks, it costs more than running the stronger model itself.

Anthropic measured such a case on the Chartography chart-reading benchmark on August 30, 2026. Low-effort Claude Opus 5 with a Claude Fable 5.1 advisor averaged 65.0 at $0.47 USD a chart and consulted on 88% of tasks. Fable 5.1 alone at `medium` effort scored 67.5. The scores matched within run-to-run noise, but the pairing cost about 1.8 times as much per task. The team should try the stronger model alone.